"Open", next to Claude's memory in Settings > Your Claude, displays the memory that Claude has saved in the new memory experience. In the older Settings layout, saved memory is found at Settings > Memory. This view doesn't include Claude Duet's working notes. Removing those notes requires deleting your Claude Duet data.